**I flipped the URL-images switch ten minutes ago and links still work**

*As org admin I turned off link-based images for our Claude API organization. Requests with linked pictures keep succeeding. Did I change the wrong thing?*

Probably not, because a change to this setting can take up to an hour to apply. To be sure, open the **Capabilities** page of the Claude Console (platform.claude.com/settings/capabilities) and confirm that **Allow images and PDFs by URL** is off. That is the control an organization admin uses to stop images and PDFs with a `url` source, and it is on by default.

Also check where the traffic runs. The setting is offered only on the Claude API, Claude Platform on AWS, and Claude Models on Google Cloud (Anthropic managed).